A federation profile with the `workspace:manage_tunnels` scope, or one with the `org:admin` scope, is what Terraform needs to manage MCP (Model Context Protocol) tunnels through the Anthropic Terraform provider. Either scope satisfies the requirement, provided that the credential is a federation profile, the kind used for workload identity federation. The tunnels' certificates are managed with the same credential.